Planning ahead, the operator at a fishing-charter booking site adds a blocklist of competitor domains to a self-hosted Claude Managed Agents server and applies the change. She intends to switch on web access next month. The next day, an agent cites a tide table that it found online.

Her blocklist did two things. Adding `web_tools.allowed_domains`, `web_tools.blocked_domains` or `web_tools.max_content_tokens` and applying the change sets that limit for every agent on the server, and it also turns on the `web_search` and `web_fetch` tools. No separate `enabled: true` is needed.

From that point, search queries and fetched URLs can carry session text to the inference provider's search service and to the sites that agents read. An operator who isn't ready for that should hold these settings back, and should check provider support and any model gateway before adding one.